**Which AWS routes to Claude have stable OpenTelemetry tracing?**

*One team here uses bedrock-runtime and another is trying Claude Platform on AWS. I remember hearing that tracing was only for the direct API.*

All three AWS options are covered, so that recollection is wrong. OpenTelemetry tracing in the Anthropic SDK, which emits spans for the SDK's requests and tool uses, is stable on each of these platforms:

- Claude API
- Amazon Bedrock
- Amazon Bedrock (bedrock-runtime)
- Claude Platform on AWS
- Claude Models on Google Cloud (Anthropic managed)
- Claude Models on Google Cloud (Google managed)
- Microsoft Foundry

Both of your teams are on platforms where the status is stable, and the same holds for Microsoft Foundry and either Google Cloud variant.